To show how a single change fared, Anthropic's single-agent-loop-kit starts its write-up with a comparison against the last variant that was kept. The table comes from `compare.py`, and tokens used are set beside the estimate. Every change gets its own such block, written while the change is being made and headed with an item number, the change, a variant written as `<vN>`, and the branch or commit. These blocks form the Changes section of the kit's `skill/templates/PLAN.md`.